Suppose you rename a local folder from "Drafts" to "Final drafts", or drag it into a different parent folder, and your cloud-run Claude session can no longer find it. The cause is how folder connections work: a session running in the cloud identifies a folder on your computer by where it sits. Once the name or place is different, the old location leads nowhere. This is the expected behavior of a connected folder in Claude Desktop.